Projects that would run for multiple months can shrink to weeks when a team no longer works within the limits of a legacy system, according to Anthropic. The reasoning is that older systems put up technical barriers that called for specialized knowledge and careful orchestration, and removing those barriers sharply accelerates feature delivery. Anthropic sets out this claim in its Code Modernization Playbook, where speed and scale of development is one of four returns on modernization.